**Q: I practice in the US. I take it the English witness statement rules aren't mine, but that brief-section-drafter still frowns on ghostwriting a declaration. Correct?**

Correct on both counts. The brief-section-drafter skill, in the litigation-legal plugin of Anthropic's claude-for-legal repository, notes that US depositions, declarations and affidavits follow different rules from PD 57AC, which it says governs trial witness statements in England & Wales and requires the witness's own words.

It adds that the same discipline applies in the US. The skill's warning reads: "A declaration in the declarant's voice that the declarant didn't write is a credibility problem at best." The declarant is the person who makes the declaration.